`edgartools-sec-data` is a skill in the Research Desk workshop, stored at research-desk/skills/edgartools/SKILL.md in anthropics/cwc-workshops. It explains how to pull SEC EDGAR data with the `edgartools` Python package: company lookup, filings, XBRL financial statements and filing sections such as Item 1A risk factors. Its description says to use it whenever a task involves SEC filings, 10-K/10-Q data or company financials. The package is preinstalled in the agent's environment, and the skill tells the agent to work in Python, with a script or `python -c`, rather than fetch sec.gov pages by hand.